The competitive-brief skill in Anthropic's marketing plugin (knowledge-work-plugins repository) suggests five common axis pairs for its Positioning Map, a 2x2 matrix for plotting competitors. They are Price vs. Capability, Ease of Use vs. Power, SMB Focus vs. Enterprise Focus (self-serve / individual vs. sales-led / team), Point Solution vs. Platform (does one thing well vs. does many things) and Innovative vs. Established (new approach vs. proven track record).